It is the last day of the month, and a controller at a wholesale bakery has balances to tie out, entries to prepare and a gap between budget and actuals to explain. The numbers live in Snowflake. He wants Claude to help with the close.

The finance plugin in Anthropic's anthropics/knowledge-work-plugins repository preps journal entries, reconciles accounts, generates financial statements, analyzes variances, manages close and supports audits. Its connectors, which link Claude to external tools through MCP servers, are Snowflake, Databricks, BigQuery, Slack and Microsoft 365, so his data warehouse is covered.

He installs it in Claude Cowork from claude.com/plugins; the plugin is also compatible with Claude Code. After installation it activates automatically, its skills fire when relevant, and he can trigger an explicit action with a slash command such as `/finance:reconciliation`.